A litigation consultant spends hours collecting court decisions before she can begin any analysis. She wants to hear how someone in a similar job has handed that gathering work to Claude.

One account appears in Anthropic's September 16, 2026 announcement that Claude Cowork, its place for bigger work, was merging with chat. Andrew Keller, a senior economist, said: "I could have Claude pull up [my legal research database], and it would pull all the cases, read them, figure out which other cases I might need, download them, and store them in a folder for my personal review." This is Keller's own report of his use. In it, Claude does the retrieving, reading, finding of related cases, downloading and filing, and the review of the folder stays with him.